An economics lecturer is preparing a class on testing trading ideas and wants to see what a plugin offers beyond handling individual test runs. The marketplace listing for TextToQuant, a Claude plugin that backtests plain English strategies on real market data, names further tools. For conditions and context there are `analyze_conditions`, `filter_by_context` and `get_context_trades`. Indicator tools include `get_indicator`, `get_indicator_preview` and `delete_indicator`. Alerts and notifications appear in `create_scan_alert`, `delete_scan_alert` and `get_notification_channels`. The listing also shows `get_candles`, `cancel_portfolio_sweep` and `describe_capabilities`. She can set these names beside the features that TextToQuant describes, such as performance by indicator context, custom indicators, and crypto market scans with alerts.